Users of Priyanka's event-booking product already reach it from Claude, but choosing a venue means reading through long text replies. She wishes they had something in the chat itself to interact with.

An MCP App does this. It is the piece of a Claude plugin that a developer includes when the plugin's MCP connector should show interactive UI in the conversation. The connector points at an MCP server that the developer builds and hosts, and with MCP Apps that server can present interactive components where the person is chatting.

The piece is optional, and a plugin is complete without it. In the order of building a plugin, adding interactive UI comes after the MCP server is built and before testing. Priyanka's server already exists, so she can build the components with MCP Apps and then test the plugin in Claude.